A ceramics teacher wants students to see fine detail in her hands during live browser lessons, and her developer, Idris, can't get the picture up to high definition. The video-sdk/web skill in the Zoom plugin states the requirement for the Zoom Video SDK for Web: 720p and 1080p video need SharedArrayBuffer, and SharedArrayBuffer needs COOP/COEP headers on the server. Idris has to set those headers on the server, then check support in code:

```js
stream.isSupportHDVideo()
```

The `stream` object is available only after `join()` completes. One side effect may appear once the headers are set. The skill notes that COOP/COEP headers cause CORS errors to `log-external-gateway.zoom.us` by blocking telemetry requests, and that these errors are harmless and don't affect SDK functionality.